A procurement analyst at a law firm notices a new model option in the firm's legal AI software and asks why the vendor added it. For Harvey's addition of Claude, Anthropic's case study gives two reasons. The first is performance: in Harvey's evaluation, Claude delivered statistically significant improvements on complex workflows requiring long-context reasoning, which means reasoning over very large amounts of text at once, as legal work with extensive documents demands. The second is Harvey's commitment to offering its customers choice. Together these led Harvey to add Claude to its platform. Niko Grupen, Harvey's Head of Applied AI, said, "We've seen it perform really well on complex workflows that require long-context reasoning." The result comes from Harvey's own testing and applies to those complex, long-context workflows.